A developer who works alone on a scheduling app, with no company behind her, wanted an Anthropic event meant for people in her position. Code with Claude London: Extended fit that description. Dated 20 May 2026 in London, it was a second event, set up to meet demand and held just for independent developers and early-stage founders.

The programme had three kinds of content. Founder stories came from people running startups, builder deep-dives looked closely at individual projects, and laptops-open workshops were led by Anthropic's Applied AI team. A solo developer could therefore hear how others had built their businesses and also work through exercises on her own machine during the same day.